`client.messages.create(...)` and the beta `client.beta.sessions.*` calls work the same way on a Claude Platform on AWS client as on the first-party `Anthropic()` client. Construction is the step that differs; afterwards usage is identical, and model IDs stay bare. In Python, with `AWS_REGION` and `ANTHROPIC_AWS_WORKSPACE_ID` set:

```python
from anthropic import AnthropicAWS

client = AnthropicAWS()
client.messages.create(
    model="claude-sonnet-5-6",
    max_tokens=1024,
    messages=[{"role": "user", "content": "Hello"}],
)
```

Some individual features are exceptions to first-party parity on this service.